**`⏸ Pending approval` status**

``⏸ Pending approval (run `claude` here and approve when asked)`` is a Claude Code status for a project-scoped MCP (Model Context Protocol) server, one defined in the project's `.mcp.json`, that you haven't approved yet. Both `claude mcp list` and `claude mcp get <name>` can print it. To clear the status, open a terminal in the project folder, start Claude Code, and approve the server when prompted:

```bash
claude
```